**Is there something that lets Claude work on my Cypress tests directly?**

Yes. The Claude marketplace on claude.com lists a plugin called Cypress. With it, Claude can create new Cypress tests, update existing ones and fix them. The plugin also lets Claude connect to Cypress Cloud, so it can see test results and use that data to manage your test suite. The listing sums it up this way: "Create, update, and fix Cypress tests. Connect to Cypress Cloud to see test results and use data to manage your test suite." You add the plugin from its marketplace page with the "Add to Claude" button.